**What exception should I catch when a Workload Identity Federation token exchange fails?**

That depends on the language of your Anthropic SDK. The general name is `WorkloadIdentityError`, and these languages differ:

- Ruby: `Anthropic::Credentials::WorkloadIdentityError`
- Go: `error`
- Java: `UnexpectedStatusCodeException`
- C#: `WorkloadIdentityException`
- PHP: `OAuthException`

The exchange endpoint, `POST /v1/oauth/token`, trades your identity provider's JWT for a short-lived Anthropic token, and it sends failures in the standard Claude API error shape. The SDK error carries the HTTP status plus the error details from the response body. In every SDK except C# and PHP you also get the request ID. Look for it on the error itself, in the exception's response headers, or inside the error's message.